Filling your registry is the first install step for self-hosted Claude Managed Agents on Kubernetes: the cluster pulls a server image, a dispatcher image, and a sandbox image that you have built. With `PLATFORM` holding the node architecture, `REGISTRY` the registry path, and `TAG` the release version, run these from the extracted archive's top directory:

```bash
docker buildx build --platform "$PLATFORM" -f kubernetes/server/Dockerfile -t "$REGISTRY/cma-server-image:$TAG" --push .
docker buildx build --platform "$PLATFORM" -f kubernetes/dispatcher/Dockerfile -t "$REGISTRY/cma-dispatcher:$TAG" --push .
docker buildx build --platform "$PLATFORM" -t "$REGISTRY/cma-sandbox:$TAG" --push kubernetes/sandbox
```

The pushed images are named `cma-server-image`, `cma-dispatcher`, and `cma-sandbox`.